**`READ_MAX_BYTES` import from `agent_toolset` broke on `anthropic` 1.x (Python). Removed?**

It was renamed. In the `anthropic` Python SDK 1.x, the constant `anthropic.lib.tools.agent_toolset.READ_MAX_BYTES` became `anthropic.lib.tools.agent_toolset.DEFAULT_MAX_FILE_BYTES`. The module path is the same as before, so only the constant's name changes:

```python
# 0.x
from anthropic.lib.tools.agent_toolset import READ_MAX_BYTES

# 1.x
from anthropic.lib.tools.agent_toolset import DEFAULT_MAX_FILE_BYTES
```

The old name no longer exists in 1.x, which makes this a breaking change for any code that still mentions it. Fix the import line, then search your project for `READ_MAX_BYTES` and replace each remaining use with `DEFAULT_MAX_FILE_BYTES`.